Each session of a board-game rules referee starts fresh: a player asks a question, and the full rulebook goes to Claude in the system prompt. The developer wants later questions checked against earlier ones for anything that breaks prompt caching, but the opening question has no predecessor to point at.

Cache diagnostics on the Claude API handles this case with a null value. Sending `"previous_message_id": null` inside the `diagnostics` object opts in without a prior message to compare against. In Python the value is `None`:

```python
r1 = client.beta.messages.create(
    model="claude-opus-5-6",
    max_tokens=1024,
    cache_control={"type": "ephemeral"},
    system=SYSTEM,
    messages=[{"role": "user", "content": "Can I trade on my first turn?"}],
    diagnostics={"previous_message_id": None},
)
```

This response's `diagnostics` field is `null`, since there was nothing to compare. The API has stored a fingerprint, though, so the second request can pass `r1.id`.